Before approving an AI agent for the front desk, the manager of a guesthouse wants to know exactly which payment actions it could reach. His staff need to start a charge, look one up later and see payments taken together. The guesthouse uses Mollie.

The Mollie plugin page in the Claude marketplace lists the tools of the Mollie MCP server, the component that its listing says turns the Mollie API into a toolkit for AI agents. The payment tools include `CreatePayment`, `CreatePaymentForCustomer`, `GetPayment`, `AggregatePayments` and `GetPaymentMethod`. Alongside them are two capture tools, `CreateCapture` and `GetCapture`. Going by the names, he can match `CreatePayment` and `CreatePaymentForCustomer` to starting a charge, `GetPayment` to looking one up and `AggregatePayments` to the combined view. The listing gives these tools by name only, without parameters.